**Why a tool-using agent gets more expensive as it runs**

A tool result that an agent fetched early in a run is paid for again on each later request. The same goes for the system prompt, the question and the tool definitions, because an agent built on the Claude Messages API sends everything again each time, and everything sent is billed as input tokens. The longer the chain of tool calls, the larger each request becomes. Two features attack separate portions of this cost: accumulated tool results are handled by programmatic tool calling, while content that repeats, such as the tool list, is handled by prompt caching.